**I read that being eligible for customer-managed encryption keys gives a Claude organization webhooks automatically. Does that hold when HIPAA readiness is enabled too?**

No. With HIPAA readiness enabled, an organization can't use organization webhooks, the Claude API beta that sends organization events to a URL you register. Eligibility for customer-managed encryption keys doesn't change that.

Access is decided by an ordered list of cases, and the first one that fits is the one that counts:

1. HIPAA readiness is enabled: organization webhooks are unavailable.
2. The organization can use customer-managed encryption keys: it has organization webhooks.
3. Anything else: request access from the Anthropic account team.

An organization that matches both the first and second cases stops at the first. The rule you read applies only where HIPAA readiness isn't enabled.